# Runbook: turning off Remote Control for a Claude Code organization

This procedure applies to Team and Enterprise plans and needs someone with the Owner role.

**Change the setting.** Open Claude Code admin settings at https://claude.ai/admin-settings/claude-code. An Owner enables or disables Remote Control there for the whole organization, and does the same for cloud sessions.

**Allow time for live sessions.** Sessions that are already connected and run Claude Code v2.1.286 or later disconnect as well, though not at the moment the switch is flipped. Each one drops the connection when it next refreshes the organization's policy, which happens about once an hour.

**Verify on a machine.** Run this command on the machine in question, which must have Claude Code v2.1.261 or later:

```text
claude doctor
```

Find the `Organization policy` line. It reports where Claude Code loaded the policy from, or explains why the policy didn't load. Inside a running session, `/status` displays the same line when the policy didn't load.

**Narrower alternative.** If only particular devices should lose Remote Control, the `disableRemoteControl` setting disables it per device, in addition to the organization-wide control. Cloud sessions have no equivalent: no per-device managed settings key exists for them, so the Owner's switch in admin settings is the place to enable or disable them.